**Manual mode and file access in Claude Code**

Manual mode, the label for Claude Code's `default` permission mode, treats reading and changing files differently. Read-only tools, such as file reads and Grep, run without approval as long as they stay within the working directory and additional directories. File modification, meaning editing or writing files, requires approval. The exception covers files such as Claude Code's own plan files and auto memory files, which it can modify without asking.